Someone who wants Claude to work with global financial market data, such as a real-time stock price, a technical indicator on a forex pair or a company's fundamentals, can find a connector for that in the Claude marketplace. It covers stocks, forex, crypto and ETFs, offers 100+ technical indicators, and delivers everything through one AI-powered interface. That connector is called Twelve Data.